# Proof obligations in openshell-policy

The openshell-policy reference in anthropics/claude-quickstarts gives each kind of Claude Managed Agents agent (a profile) a signed *ceiling*, the most network access its sessions may ever hold. OpenShell's prover checks a candidate policy against a boundary, usually the base rules plus the ceiling. Only the result `within_boundary` passes. The results `exceeds_boundary`, `unsupported`, `inconclusive`, `invalid_input` and `error` all fail, and the exit code must agree with the result.

**Sandboxes are proved at three moments.** Before creation, `prepare` proves base plus the starting grants; if that fails, no sandbox is made and the session waits on its first tool call. Just after creation, `verify-sandbox` proves the policy that the gateway reports, which a gateway-wide policy or a provider could have added to. Failure there means no worker, and the sandbox is stopped, since another would come out the same. On reuse or restart, `verify-sandbox` proves the sandbox's current policy against the ceiling as it is now. Only `exceeds_boundary`, reported with exit code 4, leads to replacement from a freshly proved starting policy. With no answer, no worker runs and the sandbox is kept. A sandbox made for another profile or agent, or missing its base rules, is replaced before any proof.

**Policy changes are proved too.** `grow` proves the gateway's candidate effective policy, rejecting a proposal that exceeds the ceiling and leaving an unproven one for a person. Promote proves each new grant alone with the base and current grants, skipping one that fails, then all new grants together, writing nothing on failure. Shrink proves base plus new grants against base plus old grants, then against base plus ceiling, and likewise writes nothing on failure. `make check` or CI proves base plus current grants and exits non-zero on failure.